An advisor checking whether a portfolio has drifted from its model or its IPS (investment policy statement) can have Claude review that drift along with performance and model mapping. The output is a draft tax-aware rebalance plan left to the advisor's evaluation, alternatives if the advisor asks for them, and a memo recording the advisor's rationale. Within Anthropic's Claude for Financial Advisors plugin, this is the `/portfolio-rebalance-review` skill.